Anthropic Java SDK 3.0.0 marks the point where the library started sending requests with Claude API version `2026-10-21`; no earlier release used it. The SDK ties its API version to its major version, using whichever API version was current when that major version was released. For a Java project still on an older major version, upgrading `anthropic-java` to 3.0.0 is the earliest step that brings in `2026-10-21`.